Requests from a ski resort's lift-ticket support tool pass through a company gateway that expects a team label on each one. The gateway keeps rejecting them, and the developer can't tell whether the label is being attached at all.

The `ant` CLI for the Claude API shows the headers a command sends when it runs with `--debug`, which prints the request and response to stderr. Custom headers come from the `ANTHROPIC_CUSTOM_HEADERS` environment variable, written as `Name: value`, one on each line:

```bash
ANTHROPIC_CUSTOM_HEADERS="X-Team: support" ant --debug models list
```

The developer looks for `X-Team: support` in the trace. On a `beta:` command, the same check reveals the automatic `anthropic-beta` header. If the label is absent, two conditions matter. The variable needs the latest version of `ant`, and the CLI ignores it on Claude Models on Google Cloud (Anthropic managed).